A team on Bedrock that wants tool arguments to start flowing before Claude completes them does not have to weigh one Bedrock variant against the other for this purpose. The Messages API provides the behavior for all models on Amazon Bedrock (bedrock-runtime) just as it does on Amazon Bedrock. Setting `eager_input_streaming` to `true` on a user-defined tool in a streaming request enables the feature, known as fine-grained tool streaming.